To give the hosted anthropics/commerce-agents merchant agent on Managed Agents a back office to call, a developer runs a local MCP server on `127.0.0.1:8201/mcp` and exposes it through a gateway or an HTTPS tunnel.

```bash
python merchant-agent/managed-agents/merchant-mcp-server/merchant_mcp_server.py
```

This is a reference implementation over a `MerchantBackend`, and a real deployment swaps in its own. The code is in the `merchant-mcp-server/` folder of `merchant-agent/managed-agents`.